An associate general counsel is closing a case from her laptop, but she cannot find the signed settlement agreement and worries the close will stall without it.

The missing file does not block it. The matter-close skill in the litigation-legal plugin of Anthropic's claude-for-legal repository includes a seed doc prompt, a step that asks for the file path of a document marking the end of the matter. The examples it names are a settlement agreement, a final order or a dismissal. The path is requested if available and is not required.

When a path is given, it appears on the "Related doc" line of the final entry that `/matter-close` appends to the matter's `history.md`. The template fills that line only if a document is provided.